**Q: Our Claude agent writes a lot, takes many turns per task, and its scores move when we change effort. We assumed the smallest model would be cheapest. Right?**

Probably not. For a workload that is output-heavy, multi-turn and effort-sensitive, expect the cheapest configuration that still clears your quality floor (the minimum eval score you fixed in advance) near the top Claude model tiers at low effort. A stronger model tends to spend fewer tokens on the same task, so it can win on cost as well as score.

Picture a grid with model tiers as rows and effort levels as columns, and budget your eval repeats around the top rows' low-effort cells. The pattern is benchmark-dependent and was measured at list prices on ordinary-sized tasks, so verify it on your own eval.